Timing data in the events of a dynamic workflow run has a defined blind spot. For Claude Managed Agents (beta), it records when each phase and each thread ran. It omits what the workflow, the plan that the agent wrote, made those phases and threads wait for. A cause that looks obvious in the timings is therefore unconfirmed. Before changing the agent or the client code to improve a past run, read the workflow, which the agent prints on request as a paid turn.